The cold-start interview of the commercial-legal plugin (anthropics/claude-for-legal) begins with a script in which Claude introduces itself as the user's commercial contracts assistant. The script says that the interview takes about ten minutes and that its aim is to learn the team's own playbook, escalation rules and deal breakers rather than generic best practices. It also announces that, after a few questions, the user will be asked for a handful of recently approved agreements, so that the team's positions can be seen in practice and not just in theory.